# Decision Guide: Environment, Model and Reply Mode for a Claude Tag Channel

A Slack channel set up for Claude Tag is configured in the Anthropic Terraform provider (public beta) through `anthropic_beta_claude_tag_slack_channel`. Its `settings` block offers `enabled`, `environment_id`, `guest_policy`, `instructions`, `model` and `reply_mode`, and none of the six is required. The questions below cover three of them.

**Should Claude's sessions run in an environment or a self-hosted runner pool?**
For an environment, give `environment_id` an identifier starting with `env_`; the environment must be active and belong to the organization. For a self-hosted runner pool, give an identifier starting with `ccpool_`; the pool must be one of the organization's that every member may use. To inherit the setting, clear it with null. The API refuses to clear an `environment_id` that names a restricted runner pool, and the apply then fails without changing anything.

**Is the choice a specific model or a model line?**
The `model` string accepts a model's identifier or a model line's name, provided the organization is entitled to it for Claude Tag. Null clears this setting too.

**How should Claude take part in the channel?**
Pick one of the four `reply_mode` options: `automatic`, `mention_only`, `always_awake` or `thread`. The decision is made per channel, because only a channel takes a reply mode. Updating a workspace with a value is refused, and updating it with null changes nothing.

**Can a reply mode be undone later?**
It can be replaced with another mode, but once stored it cannot be cleared. A channel that stores a mode refuses null, and a channel that stores none is unchanged by null. To return to Claude's default behavior, send `automatic`.